To avoid repeating a whole workflow, finish it once yourself and afterward have Claude outline the steps you took as written instructions. The other route is to supply Claude with those instructions at the start. Either path produces a skill, meaning instructions that Claude opens whenever a job matches them.